**`ALLOW_ENVIRONMENT_KEY_IN_SANDBOX`**

`ALLOW_ENVIRONMENT_KEY_IN_SANDBOX` is a host setting in the claude-quickstarts Daytona demo. Some self-hosted environments do not issue per-session secrets, and by default the webhook app force-stops a work item that has no secret and logs `REFUSED`. Exporting the variable on the host runs such items anyway, with the environment key inside the sandbox, and it also restores skill downloads:

```sh
export ALLOW_ENVIRONMENT_KEY_IN_SANDBOX=true
```

The demo's README says to do this only when every session in the environment trusts every other.